The setup script for a school district's lesson-plan tooling finishes without a complaint, yet new laptops keep ending up with a v1 release of `ant`, Anthropic's command-line tool. The admin wanted version 2.0.0, which uses Claude API version `2026-10-21`.

The cause is the script's `go install` line. The old path still resolves, and it goes on installing the latest v1 release with neither an error nor a warning. Adding `/v2` fixes it:

```bash
# Before
go install 'github.com/anthropics/anthropic-cli/cmd/ant@latest'

# After
go install 'github.com/anthropics/anthropic-cli/v2/cmd/ant@latest'
```

Only `go install` is affected. Staff who get `ant` from Homebrew or from the release downloads have nothing to edit, because the Homebrew command and the downloads are unchanged for 2.0.0. The admin should test the lesson-plan scripts against `2026-10-21` before rolling the change out.